**What format does `input_schema` take for a custom Claude tool, and can I skip it?**

You can't skip it. On a custom tool in the Claude Messages API, `input_schema` is a required object written in JSON Schema, draft 2020-12. Its `type` must be `"object"`. Two more fields are optional: `properties`, a map describing the inputs, and `required`, an array of strings. The schema serves both sides of the exchange, because it defines the shape of the `input` your tool accepts and the shape the model produces in `tool_use` blocks. A small example for a tool that takes a ticker symbol:

```json
"input_schema": {
  "type": "object",
  "properties": { "ticker": { "type": "string" } },
  "required": ["ticker"]
}
```